**Porting walkthrough: from an OpenAPI model to a structured outputs schema for Claude Opus 4.8**

Suppose an existing OpenAPI description of a forum comment is reused as the schema for structured outputs, the feature that constrains Claude's JSON to a schema:

```json
{
  "type": "object",
  "properties": {
    "editor": { "type": "string", "nullable": true },
    "body": { "type": "string" },
    "replies": { "type": "array", "items": { "$ref": "#" } }
  },
  "required": ["body"],
  "additionalProperties": false
}
```

Claude Opus 4.8 is one of the Claude 5.5 and earlier models, and three parts of this schema call for edits.

First, `nullable` belongs to OpenAPI and isn't a JSON Schema keyword. These models accept most such keywords, but later models return an error for them, so it shouldn't stay.

Second, `editor` is optional and sits before the required `body`, so its value can be skipped. Marking all properties required and allowing `null` where the input may lack a value prevents that loss. A property that stays optional belongs after the required ones.

Third, `"$ref": "#"` refers to the root schema from outside `$defs` and `definitions`. The API accepts it there, yet Claude Opus 4.8 can't nest a value in that spot. The output holds an empty or invalid value and no error is raised. This version drops the root reference and records replies as text:

```json
{
  "type": "object",
  "properties": {
    "body": { "type": "string" },
    "editor": { "type": ["string", "null"] },
    "replies": { "type": "array", "items": { "type": "string" } }
  },
  "required": ["body", "editor", "replies"],
  "additionalProperties": false
}
```

The type array on `editor` has a price. Parameters using type arrays or `anyOf` are capped at 16 across all strict schemas in a request, and they create exponential compilation cost.